To shorten long chats, an interior-design assistant rewrites older turns before sending the conversation back to Claude with its thinking blocks. The team plans an upgrade to Claude Sonnet 5.6 and hopes that its long-standing account is exempt from any rules about edited history.

No account is exempt on that model. The history-editing enforcement tied to thinking block binding applies to every account on Claude Opus 5.6, Claude Sonnet 5.6, Claude Fable 5.2 and Claude Mythos 5.2.

The upgrade plan should therefore cover the thinking block-binding controls, `thinking.block_binding` and `input_transformations`. They are enabled by the beta `thinking-binding-controls-2026-08-01` on the Claude API, Claude Platform on AWS, Amazon Bedrock and Vertex AI, with Microsoft Foundry unconfirmed. On any platform that rejects the header, the assistant should use strip-and-retry.